**Q: I read that an RTMS bot gets meeting chat, so I assume it can post replies in chat and start a recording too. Can it?**

It can't. The Zoom plugin's Meeting SDK Bot (Linux) guide, in anthropics/knowledge-work-plugins, says an RTMS bot receives audio, video, text, share and chat via WebSocket, but it is read-only. It has no recording control and cannot interact with the meeting, so it can read chat without being able to send any.

For posting and recording, the guide points to a Meeting SDK bot, which joins as a visible participant. That bot gets raw audio, video and share via the SDK, has full recording control across local, cloud and raw recording, and can send chat messages and reactions.